Renewing a Claude Enterprise MCP tunnel's server certificate, on installs that use a setup token or your own certificate authority (CA), relies on a CA key held in a Kubernetes Secret. That Secret is `mcp-tunnel`, and it must not be deleted. Cleanup after an install should also spare whichever of `tunnel-ca` or `tunnel-tls` is still named in `values.yaml`, along with `tunnel-connect`.